**Should the service account field be filled in or left empty?**

When connecting Google Cloud to Claude Tag, the console step "Name the service account, or leave the field empty" has no single right answer, because it follows from how access was granted in Google Cloud. If the IAM roles were granted straight to the federated identity (the identity that the workload identity pool recognizes from Claude's token), leave the field blank. If a dedicated service account holds the roles and Claude should act as it, enter that account's address. These are the form without a service account and the form with a service account, and each connection uses one of them.